The security lead at a meal-kit delivery startup writes notes in a chat channel such as "we know about this setting, here is where we stand." The developer who builds the team's reports wants those judgments recorded beside the Claude setting they concern, including settings that a machine already checks.

Security posture in claude.ai has attestations for this. An attestation is a person's recorded statement of how the organization stands on a control, which is one recommended setting or practice. It is not the result of a check.

Most controls can carry one. That includes automatic controls, whether their check currently passes or fails. The lead attests on the Security posture page, and the developer reads attestation changes through the Compliance API's Activity Feed, labeling them in reports as statements by people.